Dmitri owns his startup's GitHub organization. He logged in through the browser prompt without errors, yet he cannot publish the company's Model Context Protocol (MCP) server under the company name. Making his membership public changed nothing.

This is a known limitation of the official MCP Registry, which is in preview. The interactive `mcp-publisher login github` device flow cannot currently publish to an organization namespace such as `io.github.<orgname>/*`. It authenticates against a GitHub App, and GitHub App user tokens cannot read organization memberships. GitHub returns an empty list, so the registry sees no organizations that Dmitri owns and grants only his personal namespace.

Everyone is affected, whatever their role and whether or not their membership is public. The tracking issue is #1468 in modelcontextprotocol/registry. Dmitri can use GitHub Actions or a Personal Access Token that can read his organization role.